**`--aws-sigv4` and `--user` in the AWS telemetry update request**

The curl options `--aws-sigv4` and `--user` authenticate a call to Update a Telemetry Destination on Claude Platform on AWS. Together they sign the request with AWS Signature Version 4 (SigV4). The first option names the region and the signing service, `aws-external-anthropic`. The second supplies the AWS access key ID and secret access key, joined by a colon.

```bash
--aws-sigv4 "aws:amz:$AWS_REGION:aws-external-anthropic" \
--user "$AWS_ACCESS_KEY_ID:$AWS_SECRET_ACCESS_KEY"
```

These options take the place of the `Authorization: Bearer $ANTHROPIC_API_KEY` header that the direct Claude API example sends.